Halfway through a refactor, Mei realizes that she has been pasting in code with inconsistent spacing. She wants to tidy it, confirm the types still line up, and see that nothing broke.

She is working in Claude Code Action, Anthropic's Claude Code action for GitHub pull requests and issues. The anthropics/claude-code-action repository provides four development scripts, all run through Bun:

```bash
bun test               # run all tests
bun run typecheck      # type check the code
bun run format         # format code with Prettier
bun run format:check   # check code formatting
```

The two formatting scripts do different jobs. `bun run format` is the one that formats the code, using Prettier, while `bun run format:check` checks the formatting. For her messy spacing Mei runs `bun run format`, then `bun run typecheck` for the types and `bun test` for the full set of tests.